**Claude keeps turning up in public Slack channels that have similar names. Where do I check what's pulling it in?**

An auto-join channel pattern may be responsible. In Claude Tag, an admin can set such a pattern, and Claude joins a public channel whose name matches it. Slack's audit log shows these joins as the Claude app with no inviter.

Review the auto-join patterns in the Claude Tag settings at `claude.ai/admin-settings/claude-tag`. They are on the **Advanced** tab of the workspace's page or of the **Slack** page. Should no pattern match the channel's name, a member selecting **Add to channel** or **Approve and post** in a direct message with Claude is the other explanation for a join with no inviter.